**Isn't `assets/` in a Claude skill just another place for docs, same as `references/`?**

No, the two folders serve different purposes. The `references/` folder holds documentation that Claude reads for guidance when a step needs it. The optional `assets/` folder holds templates, images and data files that Claude copies or fills in. A slide outline is a typical asset. Here is an example `assets/slide-template.md`:

```markdown
# [Deck title]
## Agenda
## [Section 1]
## [Section 2]
## Next steps
```

The skill's `SKILL.md` then tells Claude to use it as a starting point, with a step such as "For slides, start from `assets/slide-template.md`." Claude fills in the bracketed parts instead of treating the file as advice.